The secretary of a housing co-operative types up every board meeting in Google Docs. The notes run long, and residents keep asking her the same things: what did the board actually agree, what was only put forward, and what has to happen next?

She can use `google-docs-meeting-decisions`, a skill in the Google Docs Skills plugin that Automations.app offers in the Claude marketplace. The skill extracts decisions, proposals and follow-up actions from Google Docs meeting notes. Each of the three corresponds to one of the residents' questions: decisions are what was agreed, proposals are what was suggested, and follow-up actions are the tasks that come afterwards. The input is the meeting notes she already keeps in Google Docs. The skill is included with the plugin, whose full listing name is Google Docs Skills - Automations.app.